Letting the Claude Go SDK generate and transform a JSON schema from a struct, with tags like `json:"plan_interest"` on its fields, puts the whole structured outputs request on the beta side. The method is `client.Beta.Messages.New`, and the types carry `Beta` in their names: `anthropic.BetaMessageNewParams` for the request, `[]anthropic.BetaMessageParam` for the conversation, and `anthropic.NewBetaUserMessage` wrapping `anthropic.NewBetaTextBlock` for each user turn.

```go
type ContactInfo struct {
	PlanInterest  string `json:"plan_interest"`
	DemoRequested bool   `json:"demo_requested"`
}

var contact ContactInfo
_, err := client.Beta.Messages.New(context.Background(), anthropic.BetaMessageNewParams{
	Model:     anthropic.ModelClaudeOpus5_6,
	MaxTokens: 1024,
	Messages: []anthropic.BetaMessageParam{
		anthropic.NewBetaUserMessage(anthropic.NewBetaTextBlock("Ana asks for an Enterprise demo.")),
	},
	OutputConfig: anthropic.BetaOutputConfigParam{
		Format: anthropic.BetaJSONOutputFormatParam{Schema: &contact},
	},
})
if err != nil {
	panic(err)
}
```